**Where does cache diagnostics stand on zero data retention and HIPAA? I figured one status implies the other.**

They differ for this feature. Cache diagnostics, meaning `/v1/messages` requests with the `diagnostics` object that compare consecutive requests to explain prompt cache misses, is eligible for zero data retention (ZDR) on a qualified basis, and restrictions apply to Covered Models. It is not HIPAA eligible.

Anthropic does not store the raw text of your prompts or Claude's outputs for this feature. One thing is kept: a fingerprint of cryptographic hashes and token-count estimates, retained briefly so that the API can compare it against your next request. That fingerprint is stored only for requests that include the `diagnostics` object.